Before changing a spend limit, the operations person at a subtitle-translation shop pauses. She has `platform.claude.com` open in two browser windows, one for the shop's direct Anthropic account and one for its AWS-billed account, and she has lost track of which is which.

The sidebar settles it. When someone signs in to the Claude Console through the AWS Console, the Claude Console is scoped to their Claude Platform on AWS organization, and an **Account managed by AWS** indicator appears in the bottom-left of the sidebar.

The window showing that indicator is the Claude Platform on AWS organization, so edits made there concern the AWS-billed account. To get back to it later, she assumes an IAM role with `aws-external-anthropic:AssumeConsole`, picks **Admin** or **Developer** on the **Claude Platform on AWS** service page, and clicks **Sign in**.